To cut costs, a catering marketplace runs many agent sessions on one large machine with a single disk. Each session works with a different caterer's saved menus, and the developer asks whether Anthropic keeps those files apart.

With Claude Managed Agents self-hosted sandboxes, ownership is split. Anthropic continues to host the memory stores (the agent's persistent files) together with their version history. The working copy that the Python, TypeScript or Go `EnvironmentWorker` downloads under `/mnt/memory/` is the operator's for the duration of the session.

So the separation is the marketplace's job. When sessions share a filesystem, it must set the permissions and isolation that keep one session away from another's directory.

Memory stores cannot be attached to self-hosted sessions on Claude Platform on AWS, and they aren't supported for them on Claude Models on Google Cloud (Anthropic managed). Cloud environments on both attach them as usual.